**Older self-hosted runners fail sessions over an unwritable base directory**

Sessions that failed after pickup, on a runner that had started without complaint, were the symptom of an unwritable base directory on earlier Claude Code self-hosted runners. Those runners made no startup check of `--base-dir` (default `/workspace`), so the problem surfaced only once a session arrived. Current runners in self-hosted environments, a public beta for Team and Enterprise plans, stop at startup instead. The older behavior belongs to versions before v2.1.225.